**Annotated listing: a test-writing specialist, argument by argument**

When the sub-tasks in a Claude Managed Agents (beta) multiagent session need different skills, each skill gets a separate agent. This Python SDK call defines one that writes and runs tests:

```python
test_writer = client.beta.agents.create(
    name="Test writer",
    description="Writes and runs tests. Give it the module path, the behavior to pin down, and the test command; it adds test files, runs them, and reports results with output.",
    model="claude-sonnet-5-6",
    system="Write focused tests for the behavior you are given, run them with the command you are given, and report pass/fail, the relevant output, and the paths of files you added. Do not edit non-test code; if the code under test looks wrong, report that instead.",
    tools=[{"type": "agent_toolset_20260401",
            "default_config": {"enabled": True, "permission_policy": {"type": "auto"}},
            "configs": [{"name": n, "enabled": False} for n in ("web_fetch", "web_search")]}],
)
```

**`model`.** Every agent picks its own. This one runs on `claude-sonnet-5-6`, while the lead that coordinates it can run on `claude-opus-5-6`.

**`system`.** The prompt is deliberately narrow. It settles what the agent may touch (test files only) and what its report contains: pass or fail, the output that matters, and the paths of new files. A suspected bug in the module becomes a line in the report, not an edit.

**`tools`.** Writing files and running commands are the job, so `default_config` leaves the toolset enabled. The `configs` list then switches off two tools by name, `web_fetch` and `web_search`, because the task has no use for the web.

**The return value.** Creating the agent does not add it to any team. The lead rosters it by placing `test_writer.id` in the `predefined_agents` list under `subagents` in the lead's own `multiagent` config. The SDK sends the `managed-agents-2026-04-01` beta header on these calls without further setup.